At a furniture-repair marketplace, a developer plans to change the connection pooler's mode with a reload, hoping that avoiding a full stop will spare the quoting agents any disruption.

A reload alone causes trouble for self-hosted Claude Managed Agents. If PgBouncer changes mode without a restart, some API requests fail, and sessions can stop answering for several minutes unless you restart your servers. So when you reload PgBouncer into session mode, or when your provider manages it, restart the servers right after the change.

On Kubernetes:

```bash
kubectl -n cma-server rollout restart deployment -l anthropic.com/role=server
```

On Docker Compose, in the running stack's directory:

```bash
docker compose restart cma-server
```

With 0.15.0 or earlier on Docker Compose, the service is `cma-onprem` instead. Wait for the restart to finish, then start a session to check that the servers work.